Input-token reduction is the second latency step for a long prompt that is read again on every Claude API call. It has two forms: trimming content that the task doesn't use, and deferring that content so it isn't part of every call. The order matters, because this step comes after prompt caching, with static content placed first, is already in place. Since trimming changes what the model sees, it counts as a win only once the project's eval shows that quality held and a measurement shows that the wait fell.